**The parts of Greptile's review agent**

Greptile's AI code review agent combines tools written by Greptile with orchestration from the Claude Agent SDK. Anthropic's customer case study describes four parts.

The first is Greptile's own investigative tooling, which predates its use of the SDK. It includes utilities that grab codebase context, find semantically similar functions and retrieve git history. Under Greptile's earlier orchestration layer these tools ran in a rigid flowchart, and the system had no way to act on what each step uncovered.

The second is the model. When the case study was written, Greptile ran on Opus 4.5. Co-founder and CEO Daksh Gupta said of it, "We believe it to be the best coding model for everything we're trying to achieve with detecting bugs and anti-patterns in code." He also said that prompt caching worked well for Greptile's use case and that the integration with MCP had been valuable.

Sub-agents, secondary agents that take on part of the work, are the third part, and Greptile uses the SDK's sub-agent capabilities heavily. One is dedicated to memory retrieval. The bank it draws from holds coding standards the customer's team has expressed, idiosyncrasies Greptile has learned about the codebase, and context from documentation, claude.md files and cursor rules. That accumulated knowledge informs every review.

Hooks are the fourth. Greptile uses this SDK feature to inject determinism where it matters, which for code review means ensuring that each file in a pull request is examined. The case study describes that as essential for enterprise customers needing coverage that is thorough and consistent.